Pages and components each have tools to design, create and edit them: `design_page`, `create_page` and `edit_page` for pages, and `design_component`, `create_component` and `edit_component` for components. Alongside these sit `design_snippet`, `create_project` and `duplicate`. All nine tools are among those listed for Subframe, the UI design plugin offered in the Claude marketplace.